**Test plan for a function that extracts tag values from cost rows (Python)**

The function below processes rows from a Usage and Cost Analytics API cost report that includes chat and session tags, meaning tags on chats and on Claude Code and Cowork sessions outside claude.ai projects. These reports are in beta for eligible Claude Enterprise organizations.

```python
def read_row(row):
    tags = row.group.tags or {}
    value = tags.get("claude_apps", {}).get("cost_code")
    return value, row.cost.amount  # cents
```

**Case A: an ordinary value.** Feed a row whose `group` is `{ "tags": { "claude_apps": { "cost_code": "CC-4410" } } }`. The expected value is `CC-4410`.

**Case B: units.** Verify that downstream formatting treats `row.cost.amount` as cents.

**Case C: an unknown value.** Supply a value that begins with `anthropic:unknown`. The caller should not bill it as a cost code, because it isn't among the tag's values.

**Case D: a different tag key.** Build the grouping string for another key and assert that only the bracketed part differs from `tags.claude_apps[cost_code]`. The `claude_apps` segment must remain exactly as written, and this grouping is the one that counts chat and session tags together with project tags.

**Case E: two groupings.** When the request uses `group_by=["tags.claude_apps[cost_code]", "claude_project_id"]`, the project share of a value is the sum of that value's rows that have a project ID. Assert that the aggregation leaves out rows without one.

Two checks fall outside unit tests. Grouping by `tags.claude_apps` has limits, so a reviewer should consult them before anyone adds a dimension or alters the date range. The reviewer should also go through the considerations for a report by project tag, since they hold for this report too.